An administrator whose bootstrap server expects credentials should not write `user:pass@` into the bootstrap config URL. Claude Desktop on third-party (3P) deployments has a dedicated setting for this purpose: a name → value object of HTTP headers that accompanies every bootstrap config fetch, with the values masked wherever diagnostics or telemetry would show them. That setting is `bootstrapHeaders` ("Bootstrap request headers"), added in Claude Desktop 1.32885.1. A bootstrap server cannot deliver it, because the app reads it only from an MDM profile or the local configuration file.